**My understanding is that Common Room's contact-actions skill also handles it when I want personalized emails for three specific people. Correct?**

That case belongs to a different skill in the Common Room plugin. For one to ten named contacts with personalized messages, the compose-outreach skill drafts the messages first and then enrolls the contacts. The contact-actions skill describes its own purpose differently. In its words, "The value is the audience", meaning who qualifies and who must be left out, together with matching the action to the signal. It treats the action itself as a single step, and every run ends with results given per contact.